Getting per-person fields and predictions out to ad platforms, ESPs (email service providers), CRMs/CDPs, data warehouses, files or webhooks takes two pieces on the Faraday customer context platform. One piece pairs a population with a payload and is called a Scope. The other sends to the destination and is called a Target. Claude can assemble both in a user's account by means of the Faraday connector.